When someone submits a single audio file and wants the text back right away, the work runs through the developer's own server. After receiving the upload from the browser, that backend creates a Build JWT (a JSON Web Token), sends `POST /aiservices/scribe/transcribe`, and hands the resulting transcript to the caller as JSON. This on-demand pattern uses Zoom Scribe's fast mode, and it is the approach advised for that case by the `scribe` skill in the partner-built Zoom plugin for Claude.